**Having the API summarize older turns for you**

A long conversation on the Claude API can be shortened without any client-side summarization code. The API itself can replace earlier turns with a summary, in place, as soon as the history goes over a token threshold. No separate request field is needed if you already use context editing, since the setting is one more entry in that feature's `context_management.edits` array:

```python
{"type": "compact_20260112"}
```

Adding this entry enables server-side compaction, a beta capability requested with the `compact-2026-01-12` beta alongside `context-management-2025-06-27`.